An online shop's support bot is set up so that a backup model can answer when the requested model refuses. Reading request logs, the developer sees that the turn after a backup answer uploads the entire chat, though no error came first.

That is intended. The bot combines server-side fallback (the `fallbacks` parameter, available with threads on the Claude API) with message threads, the beta feature that stores a conversation server-side. A thread keeps one model, so the API doesn't store a turn written by a fallback model, and that response's `id` can't be continued.

The SDK thread helper watches for a `fallback_message` entry in `usage.iterations`. When it finds one, it keeps the response and sends the full conversation in a new create request on the next turn, without waiting for a 404 error. That request retains the `model` and `fallbacks` he set.